**Validating pairs with a family ranking**

*I coded a check: haiku < sonnet < opus, and the advisor's rank must be >= the main model's. Good enough for the Claude API advisor tool (beta)?*

No, that check is wrong in both directions. The advisor (tool `model`) must be at least as capable as the executor (request `model`), but the family name doesn't determine which pairs qualify.

Valid pairs that your ranking would block:
- executor `claude-opus-4-6` with advisor `claude-haiku-5-5` or `claude-sonnet-5`
- executor `claude-opus-4-8` with advisor `claude-sonnet-5-5`

Invalid pairs that it would let through:
- executor `claude-sonnet-5` or `claude-haiku-5-5` with advisor `claude-opus-4-6`, which returns `400 invalid_request_error`

Replace the ranking with an explicit allowlist of advisor IDs for each executor ID.